Once in a while, an overnight job that reorganizes a photographer's archive dies with "unknown tool." The log shows that Claude Sonnet 5.5 asked for `bash`, while the developer had declared the tool as `Bash`. Her harness, the code that executes the model's tool calls, aborts on any name it can't match exactly.

Claude Sonnet 5.5 occasionally does this: it calls a declared tool by a name that differs only in letter case. It can also pass a known parameter under a slightly different name. A harness shouldn't treat either slip as a fatal error. Instead of aborting, it can accept the call when the match is unambiguous. It can also send back a `tool_result` with `is_error: true` that states the exact expected name, and the model usually corrects the call on its next turn.